**Runbook: clearing out old Claude Managed Agents environments over HTTP**

Use this procedure when unused environments have accumulated. An environment is the reusable template from which session containers are started, and each session refers to one by `environment_id`.

**Step 1: take inventory.** Call `GET /v1/environments`. One response may not hold everything, so walk the results with the `limit` and `page` parameters. For a closer look at a single entry, call `GET /v1/environments/{id}`.

**Step 2: pick an action for each environment.**

| Situation | Call | Effect |
| --- | --- | --- |
| Still wanted, but the settings are stale | `POST /v1/environments/{id}` | New containers get the change; existing sessions keep their original config |
| No new sessions should use it, while current sessions carry on | `POST /v1/environments/{id}/archive` | Becomes read-only; existing sessions continue; new sessions cannot reference it |
| To be removed | `DELETE /v1/environments/{id}` | Returns 204 |

**Step 3: confirm before archiving.** No unarchive operation exists, and the archived state is terminal. Search your code and configuration for the ID first, because any job that still creates sessions with that `environment_id` will be unable to do so afterward. If a replacement is needed, create it with `POST /v1/environments` and switch those jobs to the new ID ahead of the archive call.

**Step 4: make last edits early.** An archived environment is read-only, so any final correction to its configuration has to happen beforehand.

**Step 5: check scripts for the delete status.** A cleanup script that accepts only 200 as success will misreport deletions. The status to expect from a delete is 204.